Among the idle reasons in Claude Managed Agents, `retries_exhausted` is the one that reports a terminal failure. It arrives as the `stop_reason.type` of a `session.status_idle` event. The client responds in two steps: it breaks out of the event stream loop, then calls `sessions.retrieve()` to check the error state. In TypeScript:

```ts
for await (const event of stream) {
  if (event.type === 'session.status_idle' &&
      event.stop_reason.type === 'retries_exhausted') break
}
const s = await client.beta.sessions.retrieve(session.id)
```

The loop shows only this branch, and a full loop also breaks on the other exit conditions.